**Q: My understanding is that every TRES Finance rollup rule needs a `subtxType` or method filter, or it's too broad. Correct?**

No. A rollup rule consolidates repetitive sub-transactions, and according to the `tres-rollup-rules` skill in the TRES Finance plugin for Claude Code, most rules are fully defined by four key fields plus `fees`. The four are wallet, asset key, platform and direction (inflow or outflow).

The narrowing filters are methodIds, amount bounds, counterparty and `subtxType`. The skill adds one only when it sharpens a heterogeneous group, and it notes that "many good rules use none." It singles out `subtxType` as optional and tells Claude not to add it reflexively.